Replay protection in Claude API workload identity federation works by allowing each token identifier to be used once in the jwt-bearer exchange. It is on by default for a newly registered federation issuer, but it has a gap: assertions that omit the `jti` claim are still accepted, and single use is not enforced for them. The per-issuer switch is the boolean `check_jti`, which can be set in the body of the beta `POST /v1/organizations/federation_issuers` request.

```json
{ "name": "github-actions", "issuer_url": "https://token.actions.githubusercontent.com", "check_jti": false }
```